To let fields, variants and enum values be added without breaking callers, the Anthropic SDK for Rust gives each public struct and enum either private fields or the `#[non_exhaustive]` attribute. A value the SDK doesn't recognize lands in `Unknown`; where the spec permits any text, the name is `Other`. Being reachable by a public path from the crate root is what makes an item public, and newly added items begin as `pub(crate)`. An item is deprecated by marking it `#[deprecated(note = "use …")]`.